Operators who write a settings file for self-hosted Claude Managed Agents often have two questions. One is why the server rejects a setting that Anthropic documents for self-hosted deployments, and the fix in that case is a server upgrade. The other is where to find the frequently used keys with notes on each. Those notes come with the release: look in the top directory of the archive for `cma-server.example.yaml`.